**Keep it or rename it: one-word hostnames on Compose**

A print shop's order-intake agent runs on one machine with Docker Compose. Its configuration refers to office servers by single words: `proxy` appears in a vault credential, and `fileserver` is another outside host. The owner's developer is upgrading self-hosted Claude Managed Agents from 0.17.0 to 0.20.0.

After an upgrade from 0.17.0 or earlier, such dotless hostnames stop resolving. The remedy depends on where the name is used.

If the name is in an `issuer_url`, a vault credential, or a URL that an existing session uses, keep it, because tokens and credentials depend on it. In `docker-compose.yml`, map it to its address under `extra_hosts` for `cma-server`, and do the same for any `cma-egress` service. That covers `proxy`.

Any other dotless name for an outside host, such as `fileserver` here, changes to its fully qualified name.